"It feels sluggish," say teachers using a worksheet generator built on the Claude API. Some mean the pause before any text appears. Others mean how long a ten-page worksheet takes to finish once it has started.

These complaints correspond to two different measures: time to first token and output tokens per second. Fast mode's documentation, at `https://platform.claude.com/docs/en/build-with-claude/fast-mode.md`, distinguishes the two when describing what fast mode speeds up. The developer should work out which delay bothers teachers and compare it with that description before adopting the feature, which is limited to supported models, some needing a beta header.

Three more topics there affect the build. Pricing, including which tokens it applies to, determines the cost per worksheet. The interaction with caching matters if the app caches curriculum material. A fallback pattern is also documented for the developer to follow.